**Q: Money's tight, so I'm dropping from Claude Max down to Pro. I heard Anthropic claws back any unspent API credits the moment you downgrade. True?**

No. Pro isn't eligible for the monthly Claude API credits, so new credits stop when your Max plan ends, but whatever has already reached your linked Claude Console organization stays usable until it expires. The same rule applies if a Max, Ultra, or Team plan is canceled or refunded.

The window is limited, though. Unused credits expire at the end of the billing cycle (or monthly for annual plans) and don't roll over. The **Promotional credits** section of the Console's Billing page (`platform.claude.com/spending/billing`) lists the amount and the expiry date.